The winning setup for a Claude-powered recipe-scaling feature on a smart oven has been timed three times over the whole test set. The original setup was timed once, days ago, and the firmware team considers the comparison finished.

It is two passes short. When an eval hill-climb, the practice of iterating on an app against a fixed eval, aims to cut latency, three full passes are needed for the configuration that is kept. Three full passes are also needed for the baseline it is compared with. Configurations are also meant to be interleaved, with a fixed measuring client and path, so the team reruns both setups in alternation until each has three full passes before claiming the improvement.